# Troubleshooting: `E: Unable to locate package claude-desktop`

**Applies to:** the Claude desktop app on Linux (beta), installed on Ubuntu or Debian through Anthropic's apt repository.

**Symptom:** `sudo apt install claude-desktop` stops with `E: Unable to locate package claude-desktop`.

**Meaning:** apt didn't find the Claude Desktop repository that you added.

**Checks:**

1. Refresh the package lists with `sudo apt update`. On its own, `apt install` is unaware of any repository added since the most recent `apt update`.
2. Look at the repository entry:

   ```bash
   sudo cat /etc/apt/sources.list.d/claude-desktop.list
   ```

   The output should be the repository's `deb` line. An empty or missing file means the step that adds Anthropic's repository has to be run again.
3. Run `dpkg --print-architecture`. Anything other than `amd64` or `arm64` is an architecture for which the repository has no package.
4. Run `sudo apt update` once more and read the output for mentions of `downloads.claude.ai`. A network or key error there tells you that the repository was added but apt couldn't reach or verify it.

**Fallback:** when the repository is in place, is reachable, and apt still can't find the package, install from a downloaded `.deb` file. The following command reads the repository index, selects the newest package for your machine's architecture, and downloads it into the directory you are in:

```bash
curl -fLO "https://downloads.claude.ai/claude-desktop/apt/stable/$(curl -s "https://downloads.claude.ai/claude-desktop/apt/stable/dists/stable/main/binary-$(dpkg --print-architecture)/Packages" | grep '^Filename: pool/main/c/claude-desktop/claude-desktop_' | sort -V | tail -n 1 | cut -d' ' -f2)"
```

From that same directory, finish with `sudo apt install ./claude-desktop_*.deb`.